**Staying reliable in both directions on a flaky network**

An unstable connection threatens a Claude Managed Agents client with async tools twice over. A lost reply leaves a tool call waiting, and a lost stream leaves the client blind to new calls. The Python reference client handles the stream by pausing 1 second and reconnecting whenever it fails or ends early; an `anthropic.APIError` escapes the loop only with status 400, 401, 403 or 404. For replies, both approval decisions and custom tool results, it asks the SDK for far more attempts by sending through `client.with_options(max_retries=100)`.